**Worked example: mapping a mailbox viewer to Zoom Mail API endpoints**

Suppose a developer is planning a small tool that shows a Zoom mailbox's profile, its event history, its labels and the attachment of a chosen email. The developer works with the partner-built Zoom plugin for Claude from Anthropic's knowledge-work-plugins repository.

Path names come first. The plugin's rest-api skill has an `../examples/` folder, but that folder is for orchestration patterns and is not canonical for path names. Endpoint discovery belongs to `references/mail.md`, whose methods and paths are generated from the Zoom API Hub `paths` object. From it the developer selects these read calls:

```
GET /emails/mailboxes/{email}/profile
GET /emails/mailboxes/{email}/history
GET /emails/mailboxes/{email}/labels
GET /emails/mailboxes/{email}/labels/{labelId}
GET /emails/mailboxes/{email}/messages/{messageId}/attachments/{attachmentId}
```

In order, their operation IDs are `get_mailbox_profile`, `list_mailbox_history`, `list_labels_in_mailbox`, `get_label_in_mailbox` and `get_email_attachment`. The first returns the mailbox profile, the second lists the mailbox's history of events, and the last retrieves one specified attachment of an email.

Later the developer adds label management. No new path templates are needed, since the two label paths accept other methods. POST on `/emails/mailboxes/{email}/labels` creates a label (`create_label_in_mailbox`). On `/emails/mailboxes/{email}/labels/{labelId}`, PATCH is `patch_label_in_mailbox`, PUT is `update_label_in_mailbox`, and DELETE is `delete_label_from_mailbox`.